**Isn't there a single "tool use" type for Claude Managed Agents in the Anthropic TypeScript SDK? My compiler complains when I pass an MCP call to it.**

There are three, one per kind of tool, all under `Anthropic.Beta.Sessions`. Custom tool calls arrive as `agent.custom_tool_use`, built-in tool calls as `agent.tool_use`, and MCP tool calls as `agent.mcp_tool_use`. Combine them in a union if one function handles them all:

```typescript
type ToolCall =
  | Anthropic.Beta.Sessions.BetaManagedAgentsAgentCustomToolUseEvent // agent.custom_tool_use
  | Anthropic.Beta.Sessions.BetaManagedAgentsAgentToolUseEvent       // agent.tool_use
  | Anthropic.Beta.Sessions.BetaManagedAgentsAgentMCPToolUseEvent;   // agent.mcp_tool_use
```

Direction matters for the broader types too. Anything your client sends to the session is a `BetaManagedAgentsEventParams`, while anything read from the session's stream is a `BetaManagedAgentsStreamSessionEvents`. Both live in the same namespace.